Two analysts at a logistics firm compare notes over lunch. One works in a division where nothing about the database has been written down for Claude. The other already has a written guide for Claude, but it says nothing about fleet maintenance data. They wonder whether one tool can help them both.

It can. The data-context-extractor skill in Anthropic's Data Analyst plugin (anthropics/knowledge-work-plugins) has two modes. Bootstrap Mode suits the first analyst: it creates a new data analysis skill from scratch by discovering schemas, asking key questions and generating an initial skill with reference files. Iteration Mode suits the second: it improves an existing skill by loading it, asking targeted questions, and appending or updating domain-specific reference files. The deciding question is whether a skill already exists for the warehouse. If none does, Bootstrap applies; if one needs more context, Iteration does.